**Give me the numbers: platforms, release status, and model counts for async tools in Claude Managed Agents.**

Three platforms offer the feature through the Managed Agents API, and its status is Beta on each one.

| Platform | Status | Models |
| --- | --- | --- |
| Claude API | Beta | 14 |
| Claude Models on Google Cloud (Anthropic managed) | Beta | 14 |
| Claude Platform on AWS | Beta | 11 |

The Claude API and Claude Models on Google Cloud (Anthropic managed) share an identical list of 14. Claude Platform on AWS has three fewer because Claude Mythos 5.2, Claude Mythos 5.1, and Claude Mythos 5 aren't listed there. Async tools let an agent keep working and replying while its tool calls run, and the required beta header is `managed-agents-2026-04-01`.